**Google Cloud's Agent Platform rawPredict gateway format in Claude Code**

Google Cloud's Agent Platform is Google Cloud's Claude endpoint, formerly called Vertex AI, and its variable names still use the `VERTEX` spelling. Claude Code selects the rawPredict format for an LLM gateway when `ANTHROPIC_VERTEX_BASE_URL` is set with `CLAUDE_CODE_USE_VERTEX=1`. It calls `:rawPredict` and `:streamRawPredict`, plus the optional `count-tokens:rawPredict`. The gateway must forward three items unchanged: the `anthropic-beta` request header, the `anthropic-version` request header, and the `anthropic_version` request body field.